**Excluding a connector, and why an allowlist can remove all of them**

To stop a claude.ai connector such as Slack from being used in a Claude Code self-hosted environment (public beta on Team and Enterprise plans), filter it through policy. The same filter covers user-added servers, servers seeded from the runner host, and Anthropic-delivered connectors. That shared scope has a side effect: if you roll out an allowlist with only other servers in mind, Claude Code also blocks the delivered connectors. The two policy settings involved are `deniedMcpServers` and `allowedMcpServers`.